A `stop_reason` of `end_turn` can appear on the Claude Messages API while an async tool call is still running. An async tool call is one that the application answered with `status: "running"` and will complete later. In this case the response contains no tool call. Claude may end its turn this way to report on one call while another is in progress, or to answer the user. The application should treat the response as an ordinary step in the conversation: the running call's work has not ended.